**Reconciliation checklist for usage data from the beta Claude Messages API**

Work through these checks when internal cost records disagree with the `usage` object returned by `POST /v1/messages`.

**1. Were counts estimated from visible text?** Billing and rate limits on Anthropic's API follow token counts, and those counts differ from the visible content because requests are transformed for the model and output passes through a parsing stage. A row with an empty string response and a non-zero `output_tokens` is correct.

**2. Was input read from one field only?** The total is `input_tokens` plus `cache_creation_input_tokens` plus `cache_read_input_tokens`. With illustrative values of 200, 1,000 and 5,000, total input is 6,200 tokens: 1,000 went to creating the cache entry and 5,000 were read from the cache. For cached tokens split by TTL (time to live), see `cache_creation`.

**3. Was a fallback credit assumed but never applied?** A `fallback_credit_token` from a refusal refunds the cache-miss cost of retrying on the fallback model. When `usage.fallback_credit.status.type` is `not_applied`, `reason` holds one of a closed set: `wrong_organization`, `wrong_platform`, `wrong_workspace`, `body_mismatch`, `variant_fields_present`, `continuation_excluded`, `continuation_only`, `expired`, `invalid_target_model`, `not_enabled`, `reprice_unavailable` or `temporarily_unavailable`. Additions arrive as deliberate schema updates.

**4. Is a late refund expected?** None will come for a retry that was already served, because it stays at normal price. For `variant_fields_present`, and only for that reason, `remove_to_redeem` names the request fields that have to be removed. Sending the corrected request inside the token's five-minute window can still redeem the token.